The `cma-egress` install on Kubernetes, which gives self-hosted Claude Managed Agents an egress gateway between sandboxes and the internet, calls for cluster preparation in three cases. On Azure Kubernetes Service (AKS), satisfy the AKS requirements for `gateway` mode. Where node-level DNS is in use, disable it on sandbox nodes; a sandbox able to reach it fails its startup checks. Where your own network policies allow cluster DNS, exclude sandboxes from them. The install commands need OpenSSL 3.0 or later and run from the top directory of the installed release's archive.